An internal help-desk bot at a manufacturing firm answers questions about shift schedules and equipment manuals. The company gets its AI models through Microsoft Foundry. The developer who maintains the bot runs her own loop that decides when to search the manuals and when to reply, and she wants Claude inside that loop without moving to another provider.

The Messages API fits her setup. It gives direct model prompting access and is best for custom agent loops and fine-grained control, which describes a bot whose logic she writes herself. On Microsoft Foundry it has the status "Available" for all Claude models, and it is stable there.

She can keep the loop, use the Messages API on Microsoft Foundry for the steps that need a reply from Claude, and stay on the platform her company already uses.